A Claude Managed Agents cloud environment (beta) can have limited networking while still permitting package managers and MCP servers. In Java, each permission is a boolean set on a builder, one with `.allowPackageManagers(true)` and the other with `.allowMcpServers(true)`. The result is attached through `BetaCloudConfigParams.builder().networking(...)`. Both switches belong to the Anthropic Java SDK class `BetaLimitedNetworkParams`.

```java
var network = BetaLimitedNetworkParams.builder()
    .allowPackageManagers(true)
    .allowMcpServers(true)
    .build();
var config = BetaCloudConfigParams.builder().networking(network).build();
```